**Request refused, and CloudTrail is empty**

*Claude Tag says its AWS request was refused, but I can't find a sign-in event for the role. Where do I start? On another role I get an invalid-token error instead.*

If no `AssumeRoleWithWebIdentity` event appears in US East (N. Virginia) or a multi-region trail after a few minutes, Claude didn't sign in to AWS. Check that the host being called is in the connection's **Allowed hosts**, and that no allowed domain takes priority.

The second case is different. An invalid-token or provider error on the sign-in usually means the URL of your IAM identity provider doesn't exactly match the issuer, `https://identity.anthropic.com/agents`. A provider created with the bare hostname, or with any path other than `/agents`, makes every sign-in fail this way.